To make a bedtime-story app feel lively, its developer takes each finished chunk of story from the agent and replays it letter by letter on a timer. The animation can't start until the chunk arrives, so children still wait. The wait comes from how Claude Managed Agents (beta) delivers text by default: a session's stream carries the response in buffered `agent.message` events, and each one is emitted only after the model request that produced it completes. No response text reaches the app while the model is still generating it.

The feature that replaces the timer is previewing responses with event deltas, which exists for rendering text during generation. On a connection where delta previews aren't enabled, the app should expect each message's text to arrive whole.